# Repeating a `Send` or replacing history after a broken resume

After an automatic resume (the thread continuing an early-stopped turn on its own) has failed or its stream was left, there are two cases to watch on an Anthropic Go SDK message thread (beta). Repeating a `Send` that carried messages calls for setting the value again, while replacing the conversation history calls for clearing it. The value in both cases is a token that was set on the thread.